**AI change champions in Anthropic's Enterprise AI Transformation Guide for Retail**

Change champions are people whom Anthropic's Enterprise AI Transformation Guide for Retail advises retailers to identify and empower at every organizational level. They should include respected managers who influence their peers, technical experts who understand both legacy systems and AI capabilities, early adopters enthusiastic about innovation, and skeptics whose questions reveal legitimate implementation concerns. The guide recommends giving them additional training, direct access to leadership, and recognition that elevates their status and makes their advocacy visible across the organization.